Keeping unwanted music and captions out of a QuickDesign video comes down to two phrases added to the prompt, `No music score.` and `No subtitles.` The QuickDesign skill recommends including them as a precaution even with a model whose defaults for subtitles and music are milder than Seedance's. In the QuickDesign CLI, the model in question is Kling 3 Pro.